An accountant asks Claude to find a supplier's invoice email from several years back. He knows the message exists, yet Claude turns up nothing, while last month's emails are found at once.

The likely cause is the scope of email search in the Microsoft 365 connector for Claude. It covers each user's primary mailbox, including the Archive folder inside it, plus any shared mailboxes that user can access. It does not cover the Online Archive mailbox, also called the In-Place Archive, which is a separate mailbox. When a retention policy has moved a message there, the message will not appear in Claude's results.

The two similar names are easy to confuse. An email the accountant filed in the ordinary Archive folder of his primary mailbox is searchable through Claude, whereas one relocated to the Online Archive is not.